A finance student has downloaded a long annual report and a shorter quarterly one. He keeps scrolling through pages of text without finding the actual numbers he needs for his model.

According to the SEC Filings Data Extraction Reference in the 3-statement-model skill (model-builder plugin, Anthropic's anthropics/financial-services repository), the financial statements sit in Item 8 of a 10-K and in Item 1 of a 10-Q. The item number differs between the two forms, so he should go to Item 8 in the annual filing and Item 1 in the quarterly one.

From there, four parts matter for a three-statement model: the Consolidated Statements of Operations, which is the income statement; the Consolidated Balance Sheets; the Consolidated Statements of Cash Flows; and the Notes to Financial Statements, which supply the details for supporting schedules.